**I copied my `Authorization: Bearer $ANTHROPIC_API_KEY` line over to our Claude Platform on AWS script for archiving agents. Is that the right auth there?**

The Claude Platform on AWS example for the beta Archive Agent endpoint of Managed Agents uses no bearer API key. It signs the request with AWS SigV4, passing your access key pair and a session token:

```bash
curl https://aws-external-anthropic.$AWS_REGION.api.aws/v1/agents/$AGENT_ID/archive \
    -X POST \
    -H 'anthropic-version: 2026-10-21' \
    -H 'anthropic-beta: managed-agents-2026-04-01' \
    --aws-sigv4 "aws:amz:$AWS_REGION:aws-external-anthropic" \
    --user "$AWS_ACCESS_KEY_ID:$AWS_SECRET_ACCESS_KEY" \
    -H "x-amz-security-token: $AWS_SESSION_TOKEN" \
    -H "anthropic-workspace-id: $ANTHROPIC_AWS_WORKSPACE_ID"
```

The `--aws-sigv4` value ends in `aws-external-anthropic`, `--user` joins the access key ID and secret with a colon, and the session token goes in the `x-amz-security-token` header.